**Skills-driven hiring: the Skillfully approach**

Skills-driven hiring means choosing candidates by the abilities they can show, not only by the credentials they list. Skillfully, a small recruiting company in North America, applies this idea with AI-powered job simulations built on Claude through the Claude Platform. Anthropic profiled the company in a customer case study. The simulations complement the conventional resume: they place candidates in realistic workplace scenarios where they can demonstrate what they are able to do.

The starting point was a credibility problem. Candidates can now generate and submit hundreds of tailored applications automatically, which makes it hard for employers to pick out genuine talent. Brett Waikart, Skillfully's CEO, put it this way: "Employers are frustrated by resume-driven hiring because applicants can use AI to rewrite their resumes en masse." Skillfully chose not to repair a system anchored to traditional credentials. It built interactive simulations so that employers could stop reviewing what people claim they can do and start observing the skills those people can bring to the job.

Two core components power the scenarios. One is a backend for designing and deploying customizable simulations. The other is an assessment engine, which evaluates how a candidate behaves and generates objective proficiency scores.

The case study reports that candidates whom Skillfully identified on the basis of demonstrated skills were 10x more likely to convert to full-time hires than candidates found through conventional resume-driven methods.